**Lab exercise: build a payload differ for Claude API prompt caching in Python**

*Goal.* The `usage` fields show that a cached prefix broke but not where. One way to find the spot is cache diagnostics, an opt-in server-side comparison that needs no payload logging but exists only on platforms that offer it. The other way is to compare the requests yourself, which this exercise does.

*Step 1.* Log the full JSON body of several consecutive requests.

*Step 2.* Remove every `cache_control` marker. In a growing conversation the marker moves forward each turn, so it always differs between neighbours. That movement is harmless, because blocks marked by earlier requests are still cache hits.

*Step 3.* Compare adjacent pairs. The earlier prompt must reappear unchanged at the start of the later one; the newly appended turn is a legitimate difference.

```python
import json

def strip(x):
    if isinstance(x, dict):
        return {k: strip(v) for k, v in x.items() if k != "cache_control"}
    if isinstance(x, list):
        return [strip(v) for v in x]
    return x

def first_divergence(prev, curr):
    prev, curr = strip(prev), strip(curr)
    for key in ("tools", "system"):
        if json.dumps(prev.get(key)) != json.dumps(curr.get(key)):
            return key
    for i, (a, b) in enumerate(zip(prev["messages"], curr["messages"])):
        if json.dumps(a) != json.dumps(b):
            return f"messages[{i}]"
    return None
```

The function compares serialized strings without sorting keys, since Python dictionary equality would hide a change in key order.

*Step 4.* Treat the first difference inside the overlap as the invalidation point. Typical findings are the bugs that code review overlooks: nondeterministic serialization, a library that reorders keys or fields, or a value that is stable inside one request and different in the next.